# Decision guide: write the Claude API tool loop or use the tool runner

An agent that combines tools with thinking needs a loop: send a request, run whatever tools Claude calls, return the results and repeat. Claude Platform offers two ways to get one.

**The tool runner** executes this loop on the developer's behalf. Choose it when there is no wish to write and maintain the loop code.

**A hand-written loop** puts each step in the application. In Python, the body inside `while True:` calls `client.messages.create(...)` with `thinking={"type": "adaptive", "display": "summarized"}`, the `tools` list and `messages`, then continues:

```python
messages.append({"role": "assistant", "content": response.content})
if response.stop_reason != "tool_use":
    break
results = [
    {"type": "tool_result", "tool_use_id": block.id, "content": run_tool(block)}
    for block in response.content
    if block.type == "tool_use"
]
messages.append({"role": "user", "content": results})
```

Here `run_tool` stands for the application's own function. The assistant content is stored complete, thinking included, and all results from one response share one user message.

Writing it by hand brings two tasks before release. The `break` fires for every stop reason that isn't `tool_use`, so cases such as `max_tokens` need their own handling. And `while True` has no bound, so cap the requests allowed per turn.

A hand-written loop should also keep one `messages` list across questions. Tool results stored there stay available to Claude. In an illustrative inventory agent on `claude-opus-5-6`, the supplier record SUP-2 fetched for product MUG-7 serves again for a question on MUG-9, with no repeat lookup.

Tuning how much Claude thinks is a matter of adjusting effort and comparing the output and thinking token counts before and after.